**The `server_api` block of the OIDC Discovery Provider**

`server_api` connects the SPIRE OIDC Discovery Provider, the helper that publishes signing keys for Anthropic's Workload Identity Federation, to SPIRE Server's privileged API socket. The provider must be able to reach that socket.

```text
server_api {
    address = "unix:///run/spire/sockets/private/api.sock"
}
```

The provider also accepts `workload_api`, a block with `socket_path` and `trust_domain` that gets the bundle from a SPIRE Agent's Workload API. Prefer `workload_api` if the provider should not hold Server API access, or if its node cannot reach the Server.